**What the RAG guide's judge accepted as correct**

Claude 3.5 Sonnet, acting as judge in the recorded end-to-end evaluation of the Claude Cookbook guide "Retrieval augmented generation" (July 2, 2024), graded generated answers on substance. An answer was marked correct when it captured the meaning of the reference answer. Different wording did not count against it, and neither did extra detail, provided two conditions held: nothing contradicted the reference, and no critical information was missing. An answer comparing Claude 3 Haiku with Claude Instant 1.2 passed, for instance, even though it added context window and pricing details absent from the reference.